A tooling engineer has written a mod for Claude Code that raises a message whenever it has something to report. Her teammates want those messages on their desktops, without being alerted for every permission prompt as well.

Claude Code's `Notification` hook, a shell command run when a notification fires, can be narrowed to this type. The matcher `plugin_notification` fires when a mod raises a notification with `$.ui.notify`. The hook's `title` is the mod's name unless the mod set one, so she can either supply a title or let the name stand in. An empty matcher would fire on all notification types, which is what the team wants to avoid.

A teammate on a Linux desktop adds this to `~/.claude/settings.json`:

```json
{
  "hooks": {
    "Notification": [
      {
        "matcher": "plugin_notification",
        "hooks": [{ "type": "command", "command": "notify-send 'Claude Code' 'A mod sent a notification'" }]
      }
    ]
  }
}
```